**Where can I see what Claude has saved about me? I use Claude Duet too, so I assume its notes are in the same place.**

They aren't included. On Claude's legacy memory experience, you view saved memory by going to Settings > Your Claude and selecting "Open" or "Manage" next to Claude's memory. With the older Settings layout, the path is Settings > Capabilities, then "View and manage memory." That view leaves out Claude Duet's working notes, and removing those notes requires deleting your Claude Duet data. The legacy experience is the one that shows Memory in Settings > Capabilities or a "Generate memory from chat history" setting in the updated layout.